**Q: Address format not recognized in the TRES contacts export: dropped or kept?**

Kept. The `tres-export-3rd-party-contacts` skill in the TRES Finance plugin for Claude Code infers each address's network by matching its format against known patterns, such as a `KT1` prefix for a Tezos contract or `cosmos1` for Cosmos. When an address matches none of those patterns, its Network value is set to "Unknown". The skill says not to skip such an address, because it is still a valid counterparty, so it stays in the exported workbook for the user to name.